**Q: Which events does the Zoom plugin's production webhook server handle? Any health route or shutdown handling?**

Three events have handlers. The production Express.js server in the Zoom plugin's `webhook-server.md` example (anthropics/knowledge-work-plugins) uses a `switch` inside the async function `handleEvent` to route `meeting.started`, `meeting.ended` and `recording.completed`, and it logs every other event as unhandled. A `GET /health` route returns the status `ok` with a timestamp, and on `SIGTERM` the process logs a message and exits with code 0.

```javascript
app.get('/health', (req, res) => {
  res.status(200).json({ status: 'ok', timestamp: new Date().toISOString() });
});

process.on('SIGTERM', () => {
  console.log('SIGTERM received, shutting down gracefully');
  process.exit(0);
});
```